**Q: My draft came back with margin comments from reviewers. Can Claude deal with those in Word, or do I need to paste each one into a chat?**

There is no need to paste them. Claude for Word, the add-in that brings Claude into Microsoft Word, reads the comments in your open document and can be asked to resolve them. On a contract you might write "Work through all five reviewer comments as tracked changes." On a finance memo, a narrower request such as "Address the partner's comment on the Risks section" targets one thread.

When it works through comment threads, Claude edits the text that a comment is anchored to and replies with what it changed. Always review the tracked changes before accepting them.